**Q: I'm setting up CI for my MCP server's tools. What does the MCP Inspector CLI give me for listing them, calling one, and maybe putting one under load?**

Two methods cover this. `tools/list` needs no companion flags, and it includes a schema portability check. Adding `--strict` turns that check into a gate, which is the form to use in CI.

`tools/call` requires `--tool-name`. Arguments are optional and go in through either `--tool-arg` (`key=value`) or `--tool-args-json` (the whole argument object); those two flags are mutually exclusive. For load testing, `--load` calls the tool repeatedly.

```bash
mcp-inspector --cli node build/index.js --method tools/list --strict

mcp-inspector --cli node build/index.js --method tools/call \
  --tool-name mytool --tool-arg count=1
```